**Nimbus Land: deploying and running apps from Claude**

Nimbus Land is a plugin listed in the Claude marketplace. Its purpose has two parts: getting something that a user built in Claude onto the web, and operating it once it is live. The listing's tagline reads: "Deploy what you build in Claude to the web, then run it: hosting in Canada with logs, errors and builds." The listing describes the service itself as app hosting on servers in Canada, with prices set in Canadian dollars (CAD).

The first part, deployment, starts from a sentence in the conversation. By the listing's account, a user says "Deploy this to Nimbus Land", and Claude puts the work online and replies with the link. The work can be an artifact, a page, an app or a project. Neither a Git repository nor a command line is needed for this step.

The second part is operation. After a deployment, the listing says, Claude keeps the app running through the plugin. Some of that work is observation: Claude checks the app's status and reads its logs, its errors and its build logs. The rest alters the app. Claude sets environment variables, which are named configuration values supplied to an app, and secret values among them stay masked. It also rebuilds the app and runs one-off commands, for which the listing gives migrations as its example.